An identity provider or MCP (Model Context Protocol) provider that wants Claude customers to be able to manage connector access centrally has a defined route: implementing the open extension to the MCP authorization spec. Anthropic says that any such provider can do this, and that it is how support is added for enterprise-managed auth.